**One scheme test for the policy and the driver**

A URL policy in the beta browser toolset (Python and TypeScript SDKs) may receive an address with no scheme, because a supported model such as `claude-opus-5-6` can write `example.com`. The policy should prepend `https://` before reading the host. Your driver's `navigate` gets the URL as Claude wrote it, so it must apply the same test; then the browser opens what the policy checked. A shared Python helper does this (handle `"back"`, `"forward"` and `"reload"` separately):

```python
import re

SCHEME_PREFIX = re.compile(r"[a-z][a-z0-9+.-]*:", re.IGNORECASE)

def with_scheme(url: str) -> str:
    return url if SCHEME_PREFIX.match(url) else f"https://{url}"
```